An accountant's script sends invoices to Anthropic under names such as `2025/march/invoice.pdf` and `2025/april/invoice.pdf`. Kenji, who maintains it, sees both come back as `invoice.pdf`. A third upload, built from an in-memory buffer with no name attached, comes back with a name beginning `unnamed`.

Both results follow the naming rules of Upload File (`POST /v1/files`), a beta Files method of the Claude API. The file travels as a form-data part, and that part has a `filename`. The API keeps only the final path component of it, so the folders disappear. When the `filename` is absent or empty, the API substitutes `unnamed` plus the extension for the file's stored `mime_type`, provided that is known.

Kenji moves the distinguishing detail into the last component, sending `2025-march-invoice.pdf`, and gives the buffer upload an explicit `filename`.